**Q: If I switch models with `/model` in Claude Code, I assume a resumed subagent picks up the new model too. True?**

That isn't the case for a subagent launched without a model, as of Claude Code 2.1.327. When such a subagent is resumed, it stays on the model it started on, including after `/model`.

The same release made another change to resuming. A subagent that is resumed by a message from a sibling subagent now follows the session's permission settings. As a result, it may now ask for permission, or it may be refused where nobody can answer the prompt.